**Q: A completed eval round is a data point, full stop. Why would I ever throw one out?**

Finishing does not make a round comparable. In eval hill-climbing on a Claude app, `errors.jsonl` records each round's infrastructure health: retries, timeouts and served-model mismatches. Read it alongside the score and set it against the baseline's error profile.

When the two differ grossly, for instance a flood of timeouts where the baseline had hardly any, the score cannot be treated as a comparable data point. Void that round and run it again. The threshold is a gross difference from baseline, so the mere presence of entries in `errors.jsonl` is not what triggers the rerun.